To display a shared screen inside its own Win32 window, a Zoom Meeting SDK Custom UI app needs a rendering object that is ready in advance but invisible while nobody is sharing. The Windows example in the partner-built Zoom plugin (anthropics/knowledge-work-plugins) prepares one in four moves: read the client rectangle, ask the Custom UI manager for the object, attach a listener, and hide it.

```cpp
::GetClientRect(hMyWindow, &rc);
pCustomUIMgr->CreateShareRender(&pShareRender, hMyWindow, rc);
pShareRender->SetEvent(&myShareEventListener);
pShareRender->Hide();
```

The variable `pShareRender` filled in by that call points to an `ICustomizedShareRender`.